`CLAUDE_CODE_AUTO_COMPACT_WINDOW` is the environment variable for setting Claude Code's auto-compact window, the fill level that triggers compaction, in scripts and cloud environments. Its value is a token count:

```bash
CLAUDE_CODE_AUTO_COMPACT_WINDOW=200000
```

The variable takes precedence over the `/autocompact` command, the `--autocompact` flag and the `autoCompactWindow` setting, unless Claude Code ignores its value as unusable. While it is in force, `/autocompact` reports the override and saves nothing.